Each Monday, Hussein Fraser writes a summary for his research group of what their literature-review agent added to or changed in its notes the week before. He has been fetching everything and discarding the older entries by hand.

List Memory Versions, the Claude API's beta endpoint for a memory store's version history, takes a time window. `created_at[gte]` returns versions created at or after a time, and `created_at[lte]` returns versions created at or before a time. Both are optional date-time values.

```bash
curl -G https://api.anthropic.com/v1/memory_stores/$MEMORY_STORE_ID/memory_versions \
    --data-urlencode 'created_at[gte]=2026-03-09T00:00:00Z' \
    --data-urlencode 'created_at[lte]=2026-03-16T00:00:00Z' \
    -H 'anthropic-version: 2026-10-21' \
    -H 'anthropic-beta: agent-memory-2026-07-22' \
    -H "Authorization: Bearer $ANTHROPIC_API_KEY"
```

Both bounds are inclusive. If next week's window starts at the instant where this one ends, a version written exactly then matches both.